An engineering manager looks over a batch of results from the Claude Security plugin for Claude Code and wonders how hard it tried on each finding. Some were fixed, some were not, and she wants to tell a first-pass result from one that was revised.

The `attempts` field in `patches.json`, the fix job's working record, counts fix attempts for units with status `patch_written` or `declined`. It is 1 for every unit whose generator was dispatched, and 2 for a unit that went through the revision round. The value 0 is allowed in only one case: a declined unit whose workspace could not be opened. On a `skipped_stale` unit the field is ignored.

```json
"status": "declined",
"attempts": 1
```

That pair tells her the generator was dispatched, the unit did not go through the revision round, and no patch was written.